**Decision guide: what Anthropic's CLUE team fixed and what it left open**

Anyone designing an investigation agent has to decide how much of the process to prescribe. Anthropic's Detection Platform Engineering team faced that decision with CLUE (Claude Looks Up Evidence), its platform in which Claude investigates security alerts through tools. The team's reasoning, as Anthropic reported it, can be read as four decisions.

**What should be fixed?** The boundaries. The team defines what tools Claude can use and what data it can access.

**What should stay open?** The investigation strategy. Jackie Bow, the team's technical lead, reports that when Claude received tools and a goal without a rigid sequence, it often followed paths the team wouldn't have prescribed, and sometimes those paths turned up context the team would have missed.

**Which principle supports the choice?** Bow and her team point to "the bitter lesson" from AI research. The concept holds that building human-specific reasoning into models consistently performs worse than giving them general capabilities and letting them find approaches of their own.

**What should start an investigation?** When Anthropic described CLUE, an alert did: an event fired and Claude responded. Anthropic said the architecture also supports continuous exploration, in which Claude agents could actively look for suspicious patterns before any detection rule triggers. Its examples were anomalies outside every rule the team has written, and behaviors that appear normal one at a time but unusual in aggregate. This proactive mode was presented as a direction the team is heading in.